Settling who a design is for, what it should achieve and what will be delivered is a step that can come before building anything in Canva. The Claude marketplace plugin Canva Design Skills - Automations.app, made by Automations.app, has a skill that clarifies audience, objective and deliverables at that stage. The skill is named canva-design-brief.